An analytical chemist running purity checks on synthesized compounds has a results table listing each sample, how much was injected, when each peak eluted, its area and height, the column temperature and the flow rate. He needs standard names for all seven columns.

The instrument-data-to-allotrope skill in the Bio-Research plugin (anthropics/knowledge-work-plugins) has a field classification guide that maps chromatography (HPLC) output to the Allotrope Simple Model (ASM). Sample ID becomes `sample_identifier`, Injection Volume becomes `injection_volume`, and Retention Time becomes `retention_time`. The peak columns, Peak Area and Peak Height, map to `peak_area` and `peak_height`. Flow Rate maps to `flow_rate`. Column Temp is the one whose name changes most, becoming `column_oven_temperature`.

According to the guide, these mappings are derived from the Benchling allotropy library, and the chemist should consult the parser source code for his particular instrument when he needs an authoritative answer.